# Self-test: reading a script written for programmatic tool calling

Suppose `claude-opus-5-6` is asked to find the first server that logged errors. It has a `fetch_logs` tool enabled for programmatic tool calling, the Claude API feature in which Claude's code calls tools from the code execution container (version `code_execution_20260120` or later). It could write this Python:

```python
for server_id in ["srv-01", "srv-02", "srv-03"]:
    log_text = await fetch_logs({"server_id": server_id})
    errors = [line for line in log_text.splitlines() if "ERROR" in line]
    if errors:
        print(f"{server_id}: found {len(errors)} errors")
        for error in errors[-10:]:
            print(error)
        break
```

**1. Only `srv-02` has errors. How many calls are made?** Two. The `break` runs once the goal is met, so `srv-03` is never fetched.

**2. The `srv-02` log has 400 error lines. How much is printed?** One summary line with the count, followed by the last 10 errors. The rest is filtered out in the container before reaching the model's context window.

**3. How does `log_text` get its value?** The application sends a `user` message whose `tool_result` has a `tool_use_id` equal to the `id` of the pending `tool_use` block. The `content` is handed to the paused script.

```json
{
  "role": "user",
  "content": [
    { "type": "tool_result", "tool_use_id": "toolu_01", "content": "INFO started\nERROR disk full" }
  ]
}
```

That message may hold only `tool_result` blocks, and the request must pass the `container` ID and the same `tools` array.

**4. What if the log takes six minutes to fetch?** The pending call raises a `TimeoutError` in the script after roughly 4 minutes. The error reaches `claude-opus-5-6` in the `stderr` field of the `code_execution_result`, and the model typically tries the call again.